Ravi, an events coordinator on a Team plan, turned off approvals in Claude in Chrome so that it would work without stopping. Partway through a job it paused anyway and asked before using one of his connector tools. He suspects the setting didn't save.

The setting is working. In "Skip all approvals" mode, Claude doesn't pause and nothing checks its actions automatically, with an exception: a connector tool set to "Always ask." Claude is built to ask before each use of such a tool, even in Skip, and Ravi had marked that tool this way.

He should not count on that pause in every case, because a scheduled task may finish without it. Skip is meant only for tasks where he completely trusts every action, connector, file and app involved. Claude in Chrome runs on the paid plans: Pro, Max, Ultra, Team and Enterprise.